`zoom-meeting-sdk-react-native`, the React Native skill of the partner-built Zoom plugin in Anthropic's anthropics/knowledge-work-plugins repository, names three related skills. `zoom-meeting-sdk` is the parent Meeting SDK hub. `zoom-oauth` deals with auth flow and token management. `zoom-general` covers cross-product architecture decisions. The React Native skill itself concentrates on embedding Zoom meetings in React Native iOS/Android apps with `@zoom/meetingsdk-react-native`.